**Q: I grepped `strings` output from `Anthropic.dll` for `stop_reason` and got nothing. Does the C# SDK not expose it?**

It does, as `response.StopReason`. The empty result comes from how the assembly stores wire-format names, meaning the snake_case field names that the Claude API uses. Running `strings` on `Anthropic.dll` does not surface them.

Properties in the Anthropic C# SDK are the PascalCase equivalent of the wire field: drop the underscores and capitalize each word. For example, `stop_reason` becomes `StopReason` and `output_tokens` becomes `OutputTokens`:

```csharp
Console.WriteLine(response.StopReason);
Console.WriteLine(response.Usage.OutputTokens);
```

Here `response` is the message returned by your request. When you already know a wire field name, write the PascalCase property and compile rather than searching the DLL for the snake_case string.